The Box interactive connector lets a Claude user work with Box content inside the conversation. Interactive connectors are tools that appear in the chat through MCP Apps, and Anthropic listed Box among them on January 26, 2026. A user can search for files and preview documents inline, then extract insights and ask questions about that content.